Hannah automates nightly memory upkeep for a library's reference agent. Tonight her request to update a memory store in place came back with status 409, and she needs her script to decide what to do next.

The error is `BetaTargetStoreHeldErrorObject`, with `type: "conflict_error"`, from the Claude API's beta Dreams feature. A dream is an asynchronous job that reorganizes a memory store from past sessions, and another dream writing into the same store hasn't fully stopped. The error's `message` gives that dream's ID when the server can identify it.

Her script can check the other dream with `GET /v1/dreams/{dream_id}`. If it has already reached `completed`, `failed`, or `canceled`, the script retries after a short wait. Otherwise it waits for that dream to end, or cancels it with `POST /v1/dreams/{dream_id}/cancel`, and then retries.